When a Claude beta seems to have no effect on calls through Amazon Bedrock's InvokeModel API, check whether the name was sent as a header. The Claude API, and Claude in Amazon Bedrock on `bedrock-mantle` endpoints, take betas in the `anthropic-beta` header, but InvokeModel takes them from the request body. The place for them is an array with one name per element, called `anthropic_beta`.

```json
{ "anthropic_beta": ["thinking-binding-controls-2026-08-01"] }
```